**Which blocked tool calls reach a denial hook in Claude Code**

A tool call in Claude Code can be stopped in several ways: you reject the permission dialog, a `deny` rule matches, a `PreToolUse` hook blocks it, or the auto mode classifier refuses it. A denial log built on the `PermissionDenied` hook captures only the last of these, because the other three never trigger that event. To narrow such a hook to one tool, give it a tool-name matcher such as `Bash`; any value valid for `PreToolUse` also works for `PermissionDenied`.